**Q: We're a small team choosing a model, and I'm curious how other startups weighed the engineering effort. Besides accuracy, what mattered to Aura Intelligence when it chose Claude?**

The amount of tuning required was a major factor. Aura Intelligence was a startup with limited engineering resources, and Anthropic's case study says it valued Claude's ability to deliver high performance without extensive fine-tuning, meaning further training of a model on a company's own data. Setareh Lotfi, technical leader at Aura, put it this way: "We don't have as much engineering power these days. Something out of the box that solves the problem and doesn't need too many contexts and fine-tuning—that was the biggest evaluation gap." Aura uses Claude in Amazon Bedrock.